A tech lead evaluating tools for her team asks which specialized helpers come with a guided feature workflow, when each one runs, and whether developers can call one without the rest. Anthropic's Feature Development Plugin includes three agents, each triggered automatically in one phase of the seven-phase `/feature-dev` command. The `code-explorer` agent, which analyzes existing features by tracing execution paths, runs in Phase 2 (Codebase Exploration). The `code-architect` agent, which designs architectures and implementation blueprints, runs in Phase 4 (Architecture Design). The `code-reviewer` agent, which checks for bugs, quality issues and project conventions, runs in Phase 6 (Quality Review). All three can also be invoked manually: the first when exploring code, the second for architecture design, and the third after writing code.